# Design note: keeping a record of Claude Tag deletions

**Context.** Claude Tag, which is Claude working in Slack, stores sessions and their transcripts on Anthropic's side. A tool that tracks when this data is deleted will look first at the organization's audit log, which is read through the Compliance API. That log covers only some deletion paths.

**Recorded in the audit log**

- Disconnecting a Slack workspace or an Enterprise Grid
- Removing a channel's scope, the entry that holds the channel's instructions and access settings

**Not recorded in the audit log**

- Deletions that begin in Slack, such as deleting a channel or uninstalling the app
- A member selecting **Disconnect** in the **Home** tab
- Sessions deleted by the **Retention period for Claude Tag sessions** setting

**Sometimes recorded.** On the Enterprise plan with the Compliance API enabled, a beta endpoint deletes a single session, with its transcript, by ID. Such a deletion can show up as a `ccr_session_deleted` activity, but the session can have been deleted even when no activity is found.

**Decisions**

1. Treat `ccr_session_deleted` as supporting evidence, and never read its absence as a failed deletion. Store the `200` response at the time of the call, because it confirms the deletion.
2. Don't present the audit log as a complete deletion history, given the paths it omits.
3. Word the record precisely. After an API deletion, the API stops returning the session and its transcript, yet some data about the session stays. The memory notes Claude saved and the artifacts the session published remain as well. "Session and transcript deleted" is accurate, while "all related data deleted" is not.